Priya runs IT for a design agency. After switching on automatic sign-in to the company's ticketing tool inside Claude, she wants a morning tally of how many sign-ins worked and how many bounced, labelled with readable tool names.

The Compliance API activity feed has this. Each attempt to obtain an access token for an MCP server through enterprise managed authorization (auto-connect) appears as an `mcp_server_managed_auth_token_exchanged` activity:

```
GET /v1/compliance/activities?activity_types[]=mcp_server_managed_auth_token_exchanged
```

Priya groups results by the optional `outcome` field, which is "success" when the token exchange succeeded and "failure" when it was rejected. For labels she reads the optional `mcp_server_name`, the server's display name at the time of the exchange, when available. Her failure count may run low, because repeated failures with the same cause may be reported once until the cause changes.